An organization's move from a 200 to a 404 on several consecutive runs does not take it off the call list for the Compliance API's Security posture endpoint. Keep calling it. In the daily Security posture check, resolve its placeholders (stand-ins for what one source lacks) and its unresolved mismatches with no review, whatever the cause. Reopen them if a 200 comes back.